"The vendor will run all of that for us," says a developer at a mining company, whose geologists use a third-party report-drafting tool built on Claude. She has budgeted no storage and no staff time for the safeguards that the vendor asked the company to request from Anthropic.

With Enterprise Frontier Safeguards (EFS, in beta) through a vendor, part of the work stays with the customer company. The mining company holds its own bucket and key. The vendor helps set them up, but they remain in the company's hands. The company's own team also reviews each Safety Case, so someone needs to be assigned to that job.

One more gap affects her plan: Enterprise Data Controls doesn't cover requests sent through a vendor. The geologists' requests get EFS only if Anthropic approves the company and the vendor supports EFS.